**Post-Launch Review: A Garden Center's RAG Assistant on the Claude API**

**Background.** The assistant uses retrieval augmented generation (RAG), a technique that pairs information retrieval with language model generation. For each customer query, our application first pulls relevant entries from the plant catalog, then sends them into the model's context window alongside the query so that they guide the reply. The context window is the text that the model can reference while generating.

**Finding 1: some answers cited last season's stock.** Several catalog entries had never been updated. We chose RAG because it suits tasks needing current information, domain knowledge or cited sources, and because it grounds answers in evidence beyond the model's training data. Its effectiveness, however, rests on the quality and relevance of both the knowledge base and whatever gets retrieved at runtime. *Action:* refresh the catalog and inspect what retrieval returns for common queries.

**Finding 2: nobody had planned for long conversations.** Retrieved entries and chat history both have to fit in the context window. A larger window allows a model to process and answer lengthier, more complex prompts. A smaller one might limit its handling of long prompts or its coherence across an extended conversation. *Action:* estimate the text that a long session accumulates and compare it with the window of the model in use.

**Finding 3: customers noticed slow replies.** Latency is the delay from submitting a prompt to receiving the generated output, and keeping it low is crucial for a chatbot. Model size, hardware capabilities, network conditions, and the complexity of the prompt and of the response can all affect it. *Action:* examine prompt and response complexity first, since our team controls both, and then check network conditions.